The editor of a museum audio-guide app once fought rambling scripts by adding a rule to the prompt: no sentence over ten words. With Claude Fable 5.2 now writing the scripts, the narration comes out in short, jerky bursts that sound awkward aloud.

The rule itself is the likely cause. Claude Fable 5.2 sticks closely to style rules, so a strict cap on sentence length can leave its prose choppy. No code change is needed for this to appear; carrying the old prompt over is enough. The editor should review the style instructions that were written with an earlier model in mind and reconsider the fixed word limit. Prompting Claude Fable 5.2 has guidance on this under "Review prompts and harnesses designed for earlier models."